A public transit helper written in Go has three audiences. Riders texting a question want only the final route. A status page wants every message Claude produces while it checks timetables. Developers debugging a bad route want to move forward one message at a time.

One beta tool runner from the Anthropic Go SDK (`BetaToolRunner`, which automates the tool-use loop on the Claude API) offers a method for each. For the riders, `RunToCompletion()` covers simple one-shot usage and runs until Claude produces its final response:

```go
message, err := runner.RunToCompletion(context.Background())
if err != nil {
    log.Fatal(err)
}
```

Here `runner` was created with `client.Beta.Messages.NewToolRunner`, and `message` is a `*BetaMessage`. The status page fits `All()`, an iterator for processing each message in the conversation. The debugging session fits `NextMessage()`, which gives step-by-step iteration.